A request that combines long text with images and expects a written answer fits the capabilities of Claude Mythos 5.2, provided the organization is verified by Anthropic. The model works within a 1M-token context window and returns text, up to 128K tokens through the synchronous Messages API. When judging how current its answers are, June 2026 is the month that matters: training data ends there, and the same month is the reliable knowledge cutoff, the point up to which Claude Mythos 5.2's knowledge is broadest and most dependable.